**If Managed Agents accepts my session without a 400, can I trust that `allowed_domains` and `allowed_hosts` line up?**

Not completely. Claude Managed Agents (beta) has one case that passes the check at session creation. Suppose a web tool's `allowed_domains` lists `example.com`, while the `limited` environment's `allowed_hosts` lists only `*.example.com`. The check counts `example.com` as within the wildcard, so the session is created. The tool still returns nothing from `example.com` itself, because in `allowed_hosts` the wildcard matches subdomains only.

When the agent needs the site and all of its subdomains, put both `example.com` and `*.example.com` in `allowed_hosts`.